Dependabot alerts and code scanning findings are two kinds of security information on GitHub that a developer can look at from Claude Code. Reviewing the alerts and examining the findings are the examples of security features that the Claude plugin marketplace gives for one of its listings, the GitHub plugin for Claude Code.